**Retention period for Claude Tag sessions** (Enterprise plan) deletes only the copy Anthropic stores when a session ran in a self-hosted environment. Files the session left on your runners stay there, such as its local transcript, a copy of Claude's memory, uploaded files, and repository clones. The actions that delete Claude-side data leave those files too. Delete them yourself, and give each session its own fresh container so a later session can't read them.